Opening a new host is unnecessary when the sole obstacle to a Go module is its checksum lookup. That situation arises in a `limited` Claude Managed Agents (beta) sandbox when the module's host, say `go.example.com`, is not on Anthropic's well-known list but `proxy.golang.org` already holds the version in cache. Leave `allowed_hosts` and `GOPRIVATE` alone and have the agent run `go env -w GONOSUMDB=go.example.com`. Trust the host first, because this setting drops the check against `sum.golang.org`. A session that uses both settings needs every `GOPRIVATE` host listed in `GONOSUMDB`.